Thirty seconds, exit code `0`, and no prompts are the requirements for a script that hands Claude Desktop on 3P a token for a plugin marketplace. The script runs under the signed-in OS user's account whenever the marketplace is fetched or checked for updates. Speed matters beyond that limit, since a new session gives an update check just 5 seconds. A failed run leaves devices on the marketplace version they already hold. This script is the marketplace credential helper, and its path goes in the marketplace entry's `credentialHelper` key.